The Set Plugin Installation Setting endpoint of the Claude Plugins API (Claude Enterprise organizations only) returns the Plugin's setting for one target. An example 200 response has six fields: `created_at`, `installation_preference`, `plugin_id`, `target`, `type` and `updated_at`. The `type` is `"plugin_installation_setting"`, and here `target` refers to the whole organization.

```json
{
  "created_at": "2026-03-14T09:26:53.589793Z",
  "installation_preference": "auto_install",
  "plugin_id": "plugin_01JyHfbRkZvD1gW7oTqXc3Ne",
  "target": {
    "type": "organization"
  },
  "type": "plugin_installation_setting",
  "updated_at": "2026-03-14T09:26:53.589793Z"
}
```